# Roles and Lifecycle in the Zoom Cobrowse SDK

The Zoom Cobrowse SDK provides collaborative browsing on the web, in which a support agent joins a customer's browser session. The partner-built Zoom plugin for Claude, kept in the GitHub repository anthropics/knowledge-work-plugins, includes a reference skill named `zoom-cobrowse-sdk` that describes how the SDK is organized.

The skill calls the architecture the "two roles pattern." One party is the customer, identified by `role_type=1`. The other is the agent, identified by `role_type=2`. The skill lists `role_type` among the topics of its guide to JWT authentication, which covers token structure and signing.

Each role has its own integration paths. The skill's examples show the customer side built either from a CDN or from npm, and the agent side set up either as an iframe or through npm. These choices are linked to how PINs are produced: the skill says CDN distribution uses a Zoom-hosted iframe for the agent and an automatic PIN, while npm integration requires BYOP (Bring Your Own PIN) mode.

A session, according to the skill, passes through five stages in a fixed order:

```
init → start → PIN → connect → end
```

The skill's API reference names six methods for working with the SDK:

- `ZoomCobrowseSDK.init()`
- `session.start()`
- `session.join()`
- `session.end()`
- `session.on()`
- `session.getSessionInfo()`

Only the first is called on `ZoomCobrowseSDK` itself; the other five belong to the session object. Three of the method names, `init`, `start` and `end`, are also names of lifecycle stages.